An AWS SigV4 client running in a Claude Managed Agents (beta) sandbox produces an invalid signature if its secret comes from a vault as an environment variable, because it signs with a placeholder. Startup format validation can fail for the same reason: the true value is inserted only at egress. A compatible client sends the secret unchanged in an outbound request and places it somewhere the credential's `injection_location` allows. Clients meeting that description can use the `environment_variable` credential type.